**Does the browser get my credentials?**

It does not. When you send a message or approve a tool call for a Claude Managed Agents session from the locally served browser viewer, the page talks only to the `ant` process running on your machine, and the API call is made by that process. This is how the `--web` option of `ant beta:sessions connect`, in `ant` CLI 1.32.0 or later, ensures that credentials never leave the CLI.